**Q: How big is the pool of companies behind Clutch's Claude listing? And how many reviews?**

Clutch's listing in the Claude marketplace gives three figures. It says that users can access data on 430,000+ vetted companies, that those companies are spread across 150+ countries, and that the data includes 300K+ verified client reviews. Each number carries a plus sign, so the listing presents them as minimums, not exact counts. The words "vetted" for the companies and "verified" for the reviews are the listing's own descriptions of Clutch's data on B2B service providers such as agencies and consultants.